**Preinstalled SSH host programs and missing fixes**

The remote server and Claude Code preinstalled on an SSH host can lag behind the devices that run Claude Desktop. Until an administrator installs a new release's programs, the host can lack fixes that devices already have, and that includes security fixes. A release with an urgent fix can also stop accepting older copies on the host. For such a release, install its two programs at once.